A postdoc needs a residue-by-residue picture of where a binder's surface is most hydrophobic, and a fair way to say whether the result is unusual. Binder Gauntlet, Anthropic's skill for designing and checking de novo miniprotein binders, gives a SAP-like score in its developability checks reference, after Chennamsetty et al. 2009. For each residue, it sums over atoms within a 5 Å (or 10 Å) sphere the product of two terms: atom SASA (solvent-accessible surface area) divided by the maximum side-chain SASA of that residue type, and residue hydrophobicity on the Black & Mould scale with Gly = 0 as reference. The report gives the maximum per-residue SAP and lists free-surface residues with SAP > 0, meaning a net-hydrophobic exposed neighbourhood. That count is compared with the positive control or reference proteins rather than a fixed cut-off.